# Checklist before enabling Resumable Messages on a new platform or model

Run through these checks when a working integration moves to another model or cloud. Resumable Messages, in beta on select models, let Claude pause a long turn, return a resumption token, and finish in a later request.

**1. Confirm the platform and model pair.** The Claude API, Claude Models on Google Cloud (Anthropic managed and Google managed alike), and Microsoft Foundry (hosted on Anthropic) share one list of beta models on the Messages API:

| Family | Versions |
| --- | --- |
| Claude Fable | 5.2, 5.1, 5 |
| Claude Mythos | 5.2, 5.1, 5 |
| Claude Opus | 5.6, 5.5, 5, 4.8 |
| Claude Sonnet | 5.6, 5.5, 5 |
| Claude Haiku | 5.5 |

A cloud platform might support fewer models. Microsoft Foundry (hosted on Azure), for instance, lists no Claude Fable or Claude Mythos model.

**2. Don't treat an accepted request as proof of support.** The Claude API supports the feature on Claude Opus 4.8 and on Claude 5 and later models. Earlier models take the request as well, but their only pause points come directly after a server tool call or result.

**3. Look for a strict tool or an output format.** Requests like these have fewer points at which they can pause, so the application needs a path for a response that stops with no token.

**4. Compare request time limits.** Where the new environment can't keep a request running for 60 minutes, shorten the server timeout so that the turn pauses earlier.

**5. Send the opt-in.** Requests carry the `resumption-2026-10-08` beta header and `"resumption": {"type": "enabled"}`.